**Return types of the Bedrock `Memories` and `MemoryVersions` services (Anthropic Go SDK, beta)**

`BetaManagedAgentsMemory`, `BetaManagedAgentsMemoryListItemUnion` and `BetaManagedAgentsDeletedMemory` are the types returned by `client.Beta.Bedrock.MemoryStores.Memories` in the Anthropic Go SDK. None of the three has "Bedrock" in its name, even though the beta service is under `client.Beta.Bedrock`. The methods of `client.Beta.Bedrock.MemoryStores.MemoryVersions` return `BetaManagedAgentsBedrockMemoryVersion`, whose name does include the word.

```go
var memory *anthropic.BetaManagedAgentsMemory                // Memories.New, Get, Update
var item anthropic.BetaManagedAgentsMemoryListItemUnion      // element of Memories.List
var deleted *anthropic.BetaManagedAgentsDeletedMemory        // Memories.Delete
var version *anthropic.BetaManagedAgentsBedrockMemoryVersion // MemoryVersions.Get, Redact
```